**A changed beta header between requests of one turn**

Imagine a deployment that alters its beta headers while a Claude turn is waiting to be resumed. If the new headers differ from what the resumption token allows, the request fails with a 400. Disallowed differences in fields, blocks or the user profile have the same result, as does too low a `max_tokens`, and reordered keys can too. The token can be kept: fix the discrepancy and resend it. Claude Platform's Resumable Messages beta labels this error `resumption_request_changed`.